**There's a long block of instructions in the user text that my colleague swears she never wrote. What is it?**

*This is a Compliance API transcript of a session she ran on her own machine.*

It may be skill content. In a local transcript, which covers a session on a user's machine, skill content appears when the client sends it as message content, and it isn't distinguished from other user text. It can therefore look like something she typed. The condition matters in the other direction too: skill content that the client doesn't send as message content isn't covered by that rule, so don't count on seeing it locally. For remote sessions, which run in the cloud, skill content appears in the transcript.